`client.beta.sessions.create()` starts a Claude Managed Agents session from the TypeScript SDK's beta namespace. A session is a running agent instance inside an environment, the template for provisioning the container where tools execute.

```ts
const session = await client.beta.sessions.create({
  agent: agent.id,
  environment_id: environmentId,
  async_tools: { type: "enabled" },
  title: "Hello World Session",
});
```

Here `agent.id` comes from an earlier `client.beta.agents.create()` call, and `environmentId` holds the ID of an existing environment. The `async_tools` setting lets the agent keep working while tool calls run, and `title` gives the session a readable name.